**Thinking summaries arrive after the reasoning on Claude Sonnet 5.6**

A thinking summary condenses the model's reasoning. With Claude Sonnet 5.6, each one arrives only once that reasoning has ended, so it can't serve as a live indicator while the model is still thinking. Applications that stream summaries to their users have two routes: show progress by some other means, or replace the summaries with thinking titles. Thinking titles are in beta.